**From `message_start` to `message_stop`**

`message_start` opens every Claude Messages API stream, and it contains a `Message` object whose `content` is still empty. The remaining events keep a fixed order:

1. A series of content blocks. Each has a `content_block_start`, one or more `content_block_delta` events, and a `content_block_stop`.
2. One or more `message_delta` events, which indicate top-level changes to the final `Message` object.
3. A single closing `message_stop`.

These are server-sent events, which you receive by setting `"stream": true` on the request.